`superclock-onboarding` is the setup skill in the Superclock plugin for Claude, the plugin that sets real alarms on a person's iPhone from a conversation. Setup has two steps: connect Superclock, then check that an iPhone is signed in, or, for timers, a Mac. The skill is used when a person first connects Superclock or asks what it can do.